**Hi! I'm extracting event details with Claude from a PHP app, and some events have no venue. How do I mark one field as not mandatory?**

Make the property nullable by putting `?` in front of its type. In a structured outputs model, the Claude PHP SDK turns a nullable property (`?type`) into an optional field. Every non-nullable property becomes a required field.

```php
use Anthropic\Lib\Concerns\StructuredOutputModelTrait;
use Anthropic\Lib\Contracts\StructuredOutputModel;

class Event implements StructuredOutputModel
{
    use StructuredOutputModelTrait;

    public string $title;   // required
    public ?string $venue;  // optional
}
```

The PHP 8 type declaration decides the result: `$title` is required because it's a plain `string`, and `$venue` is optional because it's `?string`. This differs from the Claude Java SDK, where class-derived schemas always mark all properties as required.